**How to produce an Excel workbook and save it locally (Python SDK)**

Use this procedure to have the Excel Agent Skill build a spreadsheet through the Claude Messages API and to copy the result to your machine. It assumes that `client` is a configured Python SDK client and that `Path` and `tempfile` are imported.

1. Make the Skill available. The `skills` array inside the `container` parameter determines which Skills Claude can use, so put `xlsx` there and enable the code execution tool, which Skills require.

```python
response = client.messages.create(
    model="claude-opus-5-6",
    max_tokens=16000,
    container={
        "skills": [{"type": "anthropic", "skill_id": "xlsx", "version": "latest"}]
    },
    messages=[{
        "role": "user",
        "content": "Create a quarterly sales tracking spreadsheet with sample data",
    }],
    tools=[{"type": "code_execution_20260521", "name": "code_execution"}],
)
```

2. Find the file ID. Walk through `response.content`, keep the blocks whose own type and inner content type both match, and read `file_id` from each output they hold.

```python
file_id = None
for block in response.content:
    if block.type == "bash_code_execution_tool_result":
        if block.content.type == "bash_code_execution_result":
            for output in block.content.content:
                file_id = output.file_id
```

3. Download only if an ID turned up. `client.files.download` retrieves the file through the Files API, and `write_to_file` stores it at the path you give.

```python
if file_id:
    output_path = Path(tempfile.gettempdir()) / "quarterly_sales.xlsx"
    file_content = client.files.download(file_id=file_id)
    file_content.write_to_file(output_path)
```

The path here points to the system temp directory. The type names in step 2 are the ones that current code execution tool versions return.